**How to make a predefined subagent follow new versions**

In the Anthropic Terraform provider (public beta), an `anthropic_beta_agent` resource defines a Claude Managed Agents agent. These steps let one agent spawn another as a session thread and keep the reference on new versions of that second agent.

1. Declare the agent to be spawned as its own `anthropic_beta_agent` resource. Its `id` and `version` are read-only attributes.
2. On the spawning agent, add an entry to `multiagent.multiagent_20261001.subagents.enabled.predefined_agents`. This list names the predefined agents that can be spawned as session threads. It takes up to 20 entries, and when it is null (the default) or empty there are no predefined agents.
3. Give the entry an `agent` block. That block has two optional fields: `id`, a String holding the agent ID, and `version`, a Number selecting the specific agent version. Any `version` supplied must be 1 or greater.
4. Set `version` to the referenced agent's `version` attribute. An omitted `version` does not track releases; it stays at whichever version was latest when the agent was added.

```terraform
resource "anthropic_beta_agent" "researcher" {
  model = {
    id     = "claude-opus-5-5"
    effort = { high = {} }
    speed  = "standard"
  }
  name = "Researcher"
}

resource "anthropic_beta_agent" "lead" {
  model = {
    id     = "claude-opus-5-5"
    effort = { high = {} }
    speed  = "standard"
  }
  name = "Lead"
  multiagent = {
    multiagent_20261001 = {
      subagents = {
        enabled = {
          predefined_agents = [{
            agent = {
              id      = anthropic_beta_agent.researcher.id
              version = anthropic_beta_agent.researcher.version
            }
          }]
        }
      }
    }
  }
}
```

With this configuration, the `lead` agent's entry follows new versions of `researcher`.